**`client.beta.sessions`: create, retrieve, update (Anthropic Python SDK)**

`client.beta.sessions` manages Managed Agents sessions in the Anthropic Python SDK, within the beta namespace. Calling `create(**params)` sends POST `/v1/sessions`. `retrieve(session_id)` sends GET `/v1/sessions/{session_id}`, and `update(session_id, **params)` sends a POST to that same per-session path. The return type is identical for the three methods: `BetaManagedAgentsSession`, the object that represents a session. In the example, `client` is an SDK client and the two dictionaries hold request parameters.

```python
session = client.beta.sessions.create(**create_params)
session = client.beta.sessions.retrieve(session_id)
session = client.beta.sessions.update(session_id, **update_params)
```